`.batches.results()`, reached through `client.messages` in the Anthropic TypeScript SDK, takes a batch's `id` and exposes the output of that Message Batch, an array of Messages API requests submitted together. Call it once the batch has been processed, which `processing_status === 'ended'` indicates. Await the call, iterate with `for await`, and read the message content from entries whose result type is `"succeeded"`.

```typescript
const results = await client.messages.batches.results(batch.id);
for await (const entry of results) {
  if (entry.result.type === "succeeded") {
    console.log(entry.result.message.content);
  }
}
```